**Q: Isn't `set_messages_params()` the normal way to update `tools` on a running tool runner?**

Not for tools. On the Anthropic Python SDK tool runner, changing `tools` through `set_messages_params()` misses the prompt cache and doesn't give the runner any new function to execute. A call to a tool added this way, or dropped from `tools` this way, is answered "not found", while a tool given back as its definition still runs.

There's a stricter limit by default. Unless you created the runner with `thread=False` (which sends the whole history on each request rather than using a message thread), the definitions sent can't change during a run, and the runner raises `AnthropicError`. Use `runner.add_tools()` and `runner.remove_tools()` with `betas=["inline-tools-2026-09-15"]` instead.